**Pairing `CallWithBearerToken` with `CountTokens`**

`aws-external-anthropic:CallWithBearerToken` is the authentication-layer permission that lets a principal on Claude Platform on AWS use an API key, also called a bearer token, rather than AWS SigV4. It authorizes no route by itself, so it is granted next to the route-mapped actions the key holder should perform. A key holder that only counts tokens through `POST /v1/messages/count_tokens` needs both of these:

```text
aws-external-anthropic:CallWithBearerToken
aws-external-anthropic:CountTokens
```